Food truck owners use a small app to plan weekly ingredient spending. Its developer has Claude emit comma-separated text, then converts that into Excel with a fragile script of his own.

Anthropic's pre-built `xlsx` Agent Skill creates the Excel file directly. The Claude Messages API request names it in `container`, with type `anthropic` and version `latest`, and includes the code execution tool, which Skills require. The model must support that tool. In the Python SDK:

```python
client = anthropic.Anthropic()

response = client.messages.create(
    model="claude-opus-5-6",
    max_tokens=4096,
    container={
        "skills": [{"type": "anthropic", "skill_id": "xlsx", "version": "latest"}]
    },
    messages=[
        {"role": "user", "content": "Create an Excel file with a weekly ingredient budget"}
    ],
    tools=[{"type": "code_execution_20250825", "name": "code_execution"}],
)
```

Two steps remain. Extract each `file_id` from the response's code-execution tool result blocks, then pass it to the Files API with `client.files.download(file_id=file_id)` to get the workbook.